**Someone told me Vercel expects people to improve an agent mostly by swapping skills in and out, more than by rewriting the system prompt. Accurate?**

Yes, that matches what Andrew Qu, Vercel's Chief of Software, told Anthropic while discussing eve, the agent framework Vercel was releasing. Of the four parts he listed for an agent (tools, initial system instructions, skills and channels), he said skills are "probably the biggest thing people customize." He added: "The system prompt will be dense, but the way people actually iterate, we think, is by adding and removing skills." The words "probably" and "we think" mark this as an expectation held by Qu and Vercel; he did not present it as a measured result.